QuickDesign MCP OAuth tokens, which claude.ai receives after a user allows access on the QuickDesign consent screen, can be revoked whenever the user wants. The QuickDesign skill's privacy notes list two ways to do it. One is through QuickDesign account settings, and the other is to remove the QuickDesign connector in claude.ai.